Bluebear Security uses the Claude Compliance API, Anthropic's interface for monitoring Claude activity from security platforms, to continuously check a Claude Enterprise organization's security settings against a secure baseline. The settings it checks include SSO (single sign-on) enforcement, trusted devices, permission bypass, network egress, data retention, and connector auto-approval. When a control drifts, Bluebear opens an incident with remediation steps. It also ties Claude activity to what AI coding agents executed on developer machines.